**Scan leads versus findings in `prefix_diff.py`**

`prefix_diff.py --scan` matches regexes against code, so each line it prints is a lead. A lead becomes a finding after someone reads it and confirms it with the Claude API's response or with the pair diff, which compares consecutive captured requests:

```text
python3 shared/preserved-thinking-migration/prefix_diff.py captures/conversation-0001.jsonl
```

The scan is optional, and manual code review is mandatory. An empty result does not prove compliance with preserved thinking, the check on models such as Claude Mythos 5.2 that replayed `thinking` blocks match their earlier conversation, because an edit can be written in words the patterns do not know.